**Memory tool**

The memory tool in the Claude API lets Claude store information and retrieve it across conversations, using files that you control. It is an Anthropic-schema client tool, which means that Anthropic publishes the schema and trains Claude on it. Your application runs each memory call and sends the outcome back to Claude in a `tool_result` block.